Kenji, a line cook, finds typing on his Android phone slow after a long shift. He would like to say his questions about tomorrow's prep list aloud to Claude, starting from the home screen.

The microphone button on the Claude Android widget fits. Voice dictation means speaking in place of typing, and one tap on the microphone button starts a new chat and begins dictation. Kenji may need to grant voice permissions if he hasn't already done so, so a permission request at this point is expected. On first use he will also see a brief explanation of how automatic recording works. The widget is available on Android 8.0 Oreo and above, where it also carries a chat button and a camera button. Whatever Kenji dictates in a chat started from the widget counts toward his usage limit.